**Keep or remove: auditing firewall rules around an MCP tunnel**

An auditor reviews the rules attached to a cluster that runs a Claude Enterprise MCP tunnel stack. The firewall filters by hostname, so it should allow the hostnames that this deployment uses. (Networks can instead filter by wildcard, go through a forward proxy, or filter by IP address, which means allowing outbound TCP 443 to the ranges listed as inbound on Anthropic's IP addresses page.)

**Inbound 443 TCP to the cluster, labeled "tunnel".** Remove. The stack needs no inbound rules, only DNS and outbound connections.

**DNS.** Keep.

**Outbound 443 TCP to `elm.relay.anthropic.com` and `maple.relay.anthropic.com`.** Keep. The tunnel client, `tunnel-client`, holds long-lived connections to them at runtime. The auditor suggests replacing both entries with `*.relay.anthropic.com`. Anthropic gives notice before it adds a hostname, and with the wildcard in place such an addition requires no firewall change.

**Outbound 443 TCP to `api.anthropic.com`, unused for months.** Keep, or plan to reopen it. The setup component, `setup`, uses it on every run with a setup token, including a later replacement of the CA (certificate authority).

**Outbound to three internal MCP servers.** Keep. The stack's proxy, `mcp-proxy`, reaches them at runtime. Compare the ports and protocols with those configured in the routes.

**Outbound 443 TCP from cluster nodes to `us-docker.pkg.dev`.** This depends on the registry. Helm, cluster nodes and Docker use it for installs and upgrades, and the team's own registry mirror can take its place. Wherever cosign runs verification, that machine still needs `us-docker.pkg.dev` and `tuf-repo-cdn.sigstore.dev`.